Rosa owns a small strength gym and spends part of each week wondering about the same handful of things: who has shown interest in joining, whether members are actually coming through the door, and what has been booked. Her gym runs on Movena, and she already uses Claude. She wants to know whether she can put those questions to Claude instead.

The answer is Movena, a plugin listed in the Claude marketplace that connects Claude to Movena. Its listing says that gym owners and staff can ask about leads, member check-ins, bookings and their gym. That covers each of Rosa's recurring questions. The plugin serves her customers too, in a different way: members ask about their own training. According to the listing, the connection is read-only and works only with the user's approval in Movena.